The automation tool at a catering company offers only a generic web-request form with boxes for address, headers and body. The developer filling it in wants menu descriptions converted to vectors, so that event requests can be matched to dishes by meaning.

Such vectors are embeddings, and Voyage AI models produce them through the Atlas Embedding and Reranking API. Anthropic has no embedding model of its own. The address is `https://ai.mongodb.com/v1/embeddings`, unless the MongoDB Atlas model API key is scoped to a geography, which has its own endpoint. Two headers are set, with the key's value standing in for `$VOYAGE_API_KEY`:

```text
Content-Type: application/json
Authorization: Bearer $VOYAGE_API_KEY
```

The JSON body holds the texts in `input`, the Voyage AI model in `model` and the role of the text in `input_type`:

```json
{
  "input": ["Roasted vegetable platter", "Smoked salmon canapés"],
  "model": "voyage-4",
  "input_type": "document"
}
```